A tutoring company's backend developer needs her booking system to set up Zoom lessons, show them, change them and cancel them. She wants to know which permissions cover those basic operations. The granular OAuth scopes reference in the Zoom plugin, a partner-built Claude plugin from Anthropic's knowledge-work-plugins repository, gives a separate scope for each endpoint:

```
meeting:write:meeting        create a meeting
meeting:read:meeting         get a meeting
meeting:update:meeting       update a meeting
meeting:delete:meeting       delete a meeting
meeting:read:list_meetings   list meetings
meeting:update:status        update meeting status
```

Every one of the six also appears with an `:admin` variant and a `:master` variant, as in `meeting:delete:meeting:admin` and `meeting:delete:meeting:master`. Updating a meeting and updating its status are different endpoints with different scopes, and the scope for fetching one meeting is distinct from the scope for listing them.